**Q: Do all the Claude apps support the same kinds of connectors? I move between the browser, my laptop and my phone.**

Connectors work across the Claude apps, but the supported kinds differ. A remote connector is a remote service, and a local connector is a desktop extension that runs on your computer.

- **claude.ai on the web** supports remote connectors, including MCP Apps, which display interactive content in the conversation.
- **The Claude desktop app** supports remote connectors, plus local connectors installed as desktop extensions.
- **The Claude mobile app** supports remote connectors.
- **Cowork** supports connectors and plugins.

Remote connectors therefore cover web, desktop and mobile, while a local connector runs in the Claude desktop app.